Tomás is the only developer at a small veterinary scheduling startup. His founder wants an automated helper inside their app, and Tomás needs to know two things: what he would build it with, and where he could try out his instructions to the model before shipping. Anthropic's AI agents solutions page names a tool for each need. Developers can "Build agents and workflows with our API," meaning Anthropic's API, and they can "Test and refine prompts in the Workbench." For Tomás, the Workbench is the place to try and revise his prompts, and the API is what he builds the agent or workflow with. Anthropic states the goal of this integration as follows: "Integrate Claude's powerful AI capabilities into your apps and deliver production-grade agents faster."